Lena, a graduate student, is storing her library account for Claude for the first time, and it asks how she'll prove it's her. She uses an iPhone and a non-Apple laptop and doesn't know which option to pick.

She chose "Ask every time," the mode of Claude's saved logins (beta, gradual rollout on Pro, Max, and Ultra plans in the US) that depends on a passkey. A passkey is confirmed with a face, fingerprint, screen lock, or phone, and Claude helps create one during the first save. The choices are Apple Passwords, 1Password, and Google Password Manager.

The passkey should work on every device she owns. A Google passkey functions only in Chrome. Anthropic recommends 1Password, or Apple Passwords for people with only Apple devices. With mixed hardware, Lena's recommended choice is 1Password.